Hallucination reduction and cross-checking are two guardrails that support accuracy in a Claude customer support chatbot. To reduce hallucination, implement fact-checking mechanisms and citations, which ground each response in the information you provided. To cross-check, verify that what the agent says is consistent with your company's policies and with known facts. Both are additional steps for strengthening a deployed chatbot.